An engineer on a code-search product keeps a dozen browser tabs open to follow retrieval research, and still misses posts. She wants to name a subject and a time span, then find the results where her team already reads.

The instructions in the Field monitor quickstart for Claude Managed Agents cover that path from start to finish. They take two inputs: a topic and a lookback window, which defaults to 7 days. The first step tells the agent to search arXiv, Hacker News, lobste.rs and high-signal blogs (OpenAI, Anthropic, DeepMind, the well-known substacks) for posts in the window that match the topic. The last step tells it to write a dated digest page to Notion under the team's field-watch database, with Notion declared as an MCP server in the agent's frontmatter. These instructions are the markdown body of the agent definition, so she can adjust the list of sites there.